**A 404 in Claude for Outlook that suggests choosing another model**

Switching to a different model resolves the case where Claude for Outlook offers model choices on Foundry direct or an `anthropic`-format gateway and the chosen one doesn't work. Such errors carry no Learn more link and no extra sentence saying that Outlook needs Opus 4.7 or later, or Sonnet 5 or later. If several models are on offer, a 404 closes with the words "or choose another in the model menu." The switch is made in that model menu, at the bottom of the chat pane.